**Can a live Linked billing app take on a redirect URI at a domain unrelated to its homepage? And which edits trigger a domain check?**

It can, provided your organization proves each such domain. On a live app in Linked billing (Claude Platform OAuth, beta), the Claude Console asks for domain proof only when you change the homepage or a redirect URI. A name or logo change doesn't prompt it, although those still go to review. Once triggered, the check looks at all of the app's domains, including the ones you left alone, and lists each one that none of your organization's proven domains cover. You prove them one at a time with DNS TXT records. With invoiced billing, no domain check follows a change.